**Q: Can every Claude Team or Enterprise organization get the new memory experience, or are some left out?**

Some are left out, and some get it only under a condition. Claude's new memory experience, the improved version of memory from chats, isn't available to organizations with HIPAA agreements or public-sector agreements.

The conditional group is organizations that have set a custom data retention period covering chats. They get the new memory experience only when the new unified Claude experience is on for the organization. If your organization has such a retention period and the unified experience is off, that explains why the new memory experience is missing.